Money-related failures on the Claude API arrive under two different status codes. When a monthly spend cap stops a request, the API returns HTTP 429 with the error type `rate_limit_error`. When the trouble is with billing or payment, it returns HTTP 402 with the error type `billing_error`. Retrying is the wrong reaction to either case. An alert that looks only for 402 will miss the spend-cap situation.